Twenty or so customers and no CRM (customer relationship management system) are enough to work out who a business's best customers are, provided the work is done by hand. The approach is to go through all twenty, have the owner pick the five they would clone, and identify what those five have in common. This is the small-data version of the Ideal Customer Profile method in the lead-finder skill from Anthropic's Small Business plugin.